**Briefing for a support team lead: what guardrails on a Claude chatbot cover**

Your engineers are about to put a Claude chatbot in front of customers, and they will talk about "guardrails". The word means extra checks on what goes into the bot and what comes out of it.

Three kinds of risk need preventing in a chatbot deployment, and customer service makes them especially important: people misusing the bot, questions outside its scope, and replies that are inappropriate. Claude has inherent resilience to these situations. Guardrails are added on top of that resilience to strengthen the chatbot further.

Anthropic's customer support agent guide recommends seven:

1. Reduce hallucination.
2. Cross-check information.
3. Avoid contractual commitments.
4. Mitigate jailbreaks.
5. Avoid mentioning competitors.
6. Increase output consistency.
7. Remove personally identifiable information (PII), unless it is explicitly required and authorized.

Three of these will look familiar from coaching human agents.

*Competitors.* A competitor mention filter keeps the conversation on your brand, so that no rival's product or service appears in a reply.

*Consistency.* If the bot has a persona, such as the insurance assistant Eva in Anthropic's example, it should keep that character and style throughout. The aim holds even when a chat runs long and becomes complicated.

*PII.* Stripping it from responses is the default. The exception has two parts, and both must be met: the information is explicitly required, and including it is explicitly authorized.

When the team demonstrates the bot, ask them to show you where each of the seven is handled.